**Q: I was sure PDF support only came to the Anthropic Ruby SDK together with the Files API. Is that right?**

PDF support is older than that. The Anthropic Ruby SDK (anthropic-sdk-ruby) added the Files API in version 1.1.0 on 2025-05-22, but PDFs were already supported in version 0.1.0-alpha.1, released on 2025-04-08. That alpha added four related features:

- message token counting
- PDF support
- citations
- URL source blocks for images and PDFs, which identify an image or a PDF by its URL

PDF handling, citations, URL sources and token counting in the Ruby SDK all date back to that April 2025 alpha release.